**Advisor tool budgets are counted by your client**

For the advisor tool (`advisor_20260301`, beta in the Claude Messages API), a budget covering a whole conversation lives in your own code. Count the calls that the executor model makes to the advisor model, and take the tool out of `tools` when the count reaches your cap. Existing `advisor_tool_result` blocks can stay in the message history. One hazard: if you send earlier thinking blocks back, removing the tool can return a 400 error. Setting `prefix_mismatch_behavior` to `"drop_block"` avoids that error.